**Self-test: true or false on preserved thinking and account standing**

Background: a thinking block holds Claude's reasoning from an earlier turn, and preserved thinking determines whether the model can use a block that you send back.

**1. A request fails if it contains a thinking block from an account that has lost its good standing.**
False. If a different account produced the block and that account is no longer in good standing, the API can drop the block. The request goes through, and the model replies without the reasoning that the block held.

**2. That drop can happen on a request to Claude Opus 5.**
True. The good-standing rule covers requests to Claude Fable models, Claude Mythos models, Claude Opus 5.6, Claude Opus 5.5, Claude Opus 5, Claude Sonnet 5.6, Claude Sonnet 5.5, and Claude Haiku 5.5.

**3. Claude Opus 5 must therefore be a model with preserved thinking on the Claude API.**
False. The Claude API list has nine entries: Claude Fable 5.2, Claude Mythos 5.2, Claude Fable 5.1, Claude Mythos 5.1, Claude Opus 5.6, Claude Opus 5.5, Claude Sonnet 5.6, Claude Sonnet 5.5, and Claude Haiku 5.5. Claude Opus 5 falls under the account rule but is absent from this list.

**4. On the Claude API, Managed Agents covers fewer of those models than the Messages API.**
False. Both cover all nine. The same holds on Claude Models on Google Cloud (Anthropic managed).

**5. A Claude Haiku 5.5 request gets preserved thinking only when it asks for it.**
False. On models that have the feature, it is always on in the Messages API and in Managed Agents.